**Q: Another team in our company wants HIPAA readiness, and mine wants EFS. We use Claude on more than one platform. Will their request get in my way?**

It can, depending on the platform. HIPAA readiness requires a Business Associate Agreement (BAA) with Anthropic, and having that BAA rules out Enterprise Frontier Safeguards (EFS, in beta) on two platforms other than Claude Platform on AWS. On Claude Platform on AWS itself, a BAA alone doesn't keep you from using EFS. Two limits still apply there: an organization with HIPAA readiness turned on can't get EFS, so the teams need separate organizations, and protected health information must never go to a workspace that uses EFS.